A storage-cleanup agent built on the Claude API averages 98% on its eval, and the developer is ready to ship. Among the few failures is a run in which the agent deleted a folder it was meant to keep.

Aggregation, the way per-case scores combine into one figure, should match the question being asked, according to Claude Platform's eval guidance. The mean is right for typical-case quality. For rare, high-stakes behaviours such as data deletion or irreversible actions, a mean is diluted by the easy cases, and two alternatives reflect what matters better: fail-on-any, where one violation fails the metric, and worst-case, where the lowest result is the one reported.

For this agent, the developer keeps the mean for everyday tidying quality and scores wrongful deletion with fail-on-any. The lost folder then appears as a failed metric.